Case 31 in the eval of a furniture-assembly helper asks which bolts attach the headboard. It has been marked wrong in every round of a Claude cost-reduction search, and the developer has a fourth paragraph about bolts drafted for the prompt.

When a case fails every round, the grader is the first suspect. The grader is whatever marks each answer right or wrong, and auditing it comes before grinding more prompt content at the case. If the marking is faulty, further prompt edits chase a failure that may not exist.

So the developer sets the draft aside, reads Claude's actual answers to case 31, and compares them with what the grader accepted and rejected. Grading errors can be large enough to matter: re-grading reduced a claimed +9-point win to +3 in one measured case. Prompt work on the case resumes only if the failure survives the audit.